**Q: Thread error codes in the Claude Messages API. Which ones come with no extra fields?**

Four of them. The Messages API defines four thread error-detail objects whose only field is `error_code`, a fixed string that identifies the error:

- `ThreadAlreadyContinuedErrorDetails` has the code `"thread_already_continued"`.
- `ThreadContinueInFlightErrorDetails` has the code `"thread_continue_in_flight"`.
- `ThreadFingerprintMismatchErrorDetails` has the code `"thread_fingerprint_mismatch"`.
- `ThreadNotFoundErrorDetails` has the code `"thread_not_found"`.

A complete `ThreadNotFoundErrorDetails` object therefore looks like this:

```json
{"error_code": "thread_not_found"}
```

With these four objects, the code string is the only thing to branch on. Another thread error object, `ThreadUnsupportedRequestErrorDetails`, differs because it can also carry an `unsupported` array.